A support bot that answers one customer question at a time is a simple agent, and in the Claude Managed Agents beta it should not be spreading its work over many agents. The cost grows with each participant, because all of the agents in a run spend tokens. The capability to leave off for such an agent is dynamic workflows, governed by the `workflows` setting. Agents that do have it on should start runs only for the tasks that call for them.